**I like to tune `temperature` and `top_p` together for creative writing prompts. Does that habit carry over to Claude Opus 4.1?**

Not on that model. Claude Opus 4.1 accepted `temperature` or `top_p`, but specifying both was not allowed. Of those two sampling parameters, pick the one you want to adjust and leave the other out of the request. The restriction was stated when Claude Opus 4.1 launched on August 5, 2025. Anthropic described the model as an incremental update to Claude Opus 4 with enhanced capabilities and performance improvements, so the either-or rule on these two parameters is worth checking in any request settings you reuse with Opus 4.1.